Before editing Claude's standing guidance in dozens of Slack channels, a chip designer's Java utility fetches each channel's stored settings, changes the text and sends everything back. Its author worries about the channels whose sessions run on machines reserved for the verification team.

Those machines form a restricted pool, a self-hosted runner pool that only some members may use. In the Claude Tag API (beta, Claude Enterprise organizations only), reading a channel or workspace on such a pool returns the pool's `ccpool_` ID in `environment_id` (`environmentId` in Java), like any other. Resending that ID to the level that stores it makes no change to the environment, so the utility needs no special case for that field.

The API also allows putting a channel or workspace on a pool that every member may use. A level that is currently on a restricted pool can't be moved that way: that request returns `400` with `runner_pool_restricted`.